Someone reading a plant's setup summary or config profile page can learn whether a rate is confirmed, who supplied it and on what date, yet will not find the number itself. The same prohibition on values covers customer-facing artifacts, the gaps list of missing items, sample data and logs. These six off-limits places for labor, burden and other commercial rate values make up the forbidden half of the audience rule in Claude for Manufacturing, a plugin from Anthropic's claude-plugins-official repository.